**`autoUpdatesChannel` in Claude Code**

`autoUpdatesChannel` is the Claude Code setting that picks the release channel followed by background auto-updates and by `claude update`. It takes two values:

- `"latest"` is the default. New features, including support for new models, arrive as soon as they're released.
- `"stable"` runs a version that is typically about one week old and skips releases that have major regressions.

The setting doesn't choose the channel for Homebrew, apt, dnf or apk installations. Homebrew uses the cask name, and the Linux packages use the repository.